**A conversation about retries and parameters in two SDKs**

Two engineers were comparing their uses of the Claude SDK tool runner, the beta helper that loops over tool calls automatically.

"My Python loop raises the token limit midway and nothing else changes," said the first, showing one line:

```python
runner.set_messages_params(lambda params: {**params, "max_tokens": 2048})
```

"That's expected in Python," her colleague said. "`set_messages_params()` changes request parameters without taking over message history. The runner keeps appending the assistant message and tool result."

"What counts as taking over?"

"By default the runner manages conversation state. You take over by modifying its messages inside the loop body, usually to discard a response and resend, to inject a follow-up, or to build a tool result yourself."

"So the TypeScript method is the same thing in camel case?"

"No. `setMessagesParams()` replaces the parameters that you read through `runner.params`, but calling it in the loop, like calling `pushMessages()`, marks the state as yours. The iteration's assistant message and tool result are dropped, and your state is what gets sent next."

"That sounds inconvenient."

"It suits retries. When `message.stop_reason === "max_tokens"`, the response was truncated and I don't want it in the history." He showed the core of his `for await (const message of runner)` body:

```typescript
if (message.stop_reason === "max_tokens") {
  const current = runner.params.max_tokens;
  if (current >= 8192) break;
  const doubled = Math.min(current * 2, 8192);
  runner.setMessagesParams((params) => ({ ...params, max_tokens: doubled }));
}
```

"The truncated message isn't appended, the same turn runs again with twice the budget, and the loop breaks at the 8192 ceiling I chose."